**Q: The removal endpoint gave me a bare 400. I figure toggling Claude off and retrying will clear it?**

It won't. When a Claude Tag API (beta, Claude Enterprise organizations only) channel removal returns `400` without an `error_code`, nothing was removed, and Claude's on or off state isn't the reason. There are two causes, and both apply to every organization:

- **Group direct message.** The ID belongs to a Slack group direct message. Skip it.
- **Owner-managed settings.** The channel has certain settings that an organization owner manages in claude.ai, such as a restricted runner pool. Ask an organization owner to remove the channel in claude.ai.

Turning Claude off on the channel is the remedy for a different response, the `400` that carries `slack_channel_enabled`.